**I'm new to Anthropic's Compliance API. I assumed that when I list chats, each item would come with the conversation itself. Is that how it works?**

No. The object used for listing chats in the Compliance API is `ChatListResponse`, and it carries chat metadata without the messages. Calling `GET /v1/compliance/apps/chats` tells you about the chats, but the text of the conversations is not part of that response. Message history has its own endpoint, which works on one chat at a time and takes that chat's ID in the path:

```
GET /v1/compliance/apps/chats/{claude_chat_id}/messages
```